A museum educator named Yuki receives a link to a quiz app that a friend built with Claude. She likes it but wants her own version, with a richer interface and the ability to work with her exhibit files.

The quiz is a Claude-powered artifact, an AI-powered app built in the Claude app. Anthropic's July 25, 2025 article lists three things users can do with these: use a Claude API within their artifacts; process files and create rich UIs (user interfaces) with React; and see, fork, and customize any artifact. Forking means making one's own copy to change.

Yuki can therefore look at her friend's artifact, fork it, and customize it, using file processing for her exhibit material and React for the interface.